**Q: I'm the whole communications department at our nonprofit, and I'm forever behind on campaigns. Which parts of that work does the Claude for Nonprofits plugin cover?**

The marketing skills in Anthropic's Claude for Nonprofits plugin cover four tasks. They can plan a campaign for the team the nonprofit actually has, draft material in the organization's voice, turn a report into a deck, and give a second read before anything goes out. Anthropic groups these under the heading "Reach more people, in your voice." The plugin's setup includes teaching Claude how the organization writes, and the plugin comes installed for every verified nonprofit.